Before deep debugging of a Flutter app built on Zoom's Video SDK, a developer can run a short set of checks first. Those checks are collected in `RUNBOOK.md`, under `partner-built/zoom-plugin/skills/video-sdk/flutter/` in the anthropics/knowledge-work-plugins repository on GitHub. The skill is entered through `SKILL.md`, and this extra file is only a recommended operational convention that the skill does not require. Its title is the Video SDK Flutter 5-Minute Preflight Runbook, and it ships with the partner-built Zoom plugin.